**Troubleshooting Claude API citations: wrong size or wrong text**

These entries cover the citations feature of the Claude API, which is supported on all current Claude models. Each citation includes `cited_text`, the passage of your document that backs a statement.

**Symptom: `cited_text` holds a sentence or two, but you wanted the full article.**
The article was probably sent as a plain text document, which is split into sentences automatically. Resend it as a custom content document, a type in which you define the chunks, and place the whole body in one text block:

```python
"source": {"type": "content", "content": [{"type": "text", "text": body}]}
```

With one block for the article, `cited_text` becomes the entire article.

**Symptom: citations turned into long passages after a change to the request code.**
Check whether the document type changed. In the Claude Cookbook notebook, which uses `claude-sonnet-5-5`, the same PetWorld help center articles are cited by sentence as plain text and as whole articles when each is a single custom content chunk. Return to plain text documents to get sentence-level citations again.

**Symptom: sentence boundaries produce awkward citations for a document.**
Some documents don't work well with automatic sentence chunking. Switch those to custom content documents and choose the chunk boundaries yourself.

**Symptom: a warning placed in `context` never appears as a citation.**
This is expected behavior. The Cookbook's loyalty program example puts a notice in the document's `context` field saying that the article has not been updated in 12 months. Claude can let that warning inform its response, but text in `context` is not available for citation.